A quoting bug left a Mac user's project with a stray entry whose name is just a backslash. She asks Claude Code to delete it, and the command is handled as a serious removal even though she's nowhere near a system folder:

```bash
rm -rf "\\"
```

Claude Code treats an `rm` or `rmdir` target made up only of backslashes as a critical path, the category of protected targets that includes the filesystem root and Windows drive roots. The reason comes from Windows: Git Bash there reads a lone backslash as the current drive's root. The check applies on every platform, which is why it reaches her Mac as well.

Since Claude Code recognizes the target as critical, no allow rule approves the command. Its handling depends on the permission mode of her session.